A board-game publisher offers a rules assistant in two settings. Casual players should get each improvement as soon as it ships, but a weekend tournament needs every table to consult one fixed configuration, even if the team edits the prompt on Saturday.

Claude Managed Agents covers both through how a session references its agent, the persisted, versioned object holding model, prompt and tools. In the Python SDK:

```python
# Casual play: latest version
session = client.beta.sessions.create(
    agent=agent.id,
    environment_id=environment_id,
)

# Tournament: fixed version
session = client.beta.sessions.create(
    agent={"type": "agent", "id": agent.id, "version": agent.version},
    environment_id=environment_id,
)
```

The string form resolves to whichever version is latest when the session is created. The object form pins the session to the given integer. Both `agents.create()` and `agents.update()` return `version`, so the team can store the tournament's number next to the agent ID.